`event_start` and `event_delta` can be skipped by a Claude Managed Agents (beta) client without any loss of correctness. They exist to preview events during generation, as a best-effort display aid. The record lies in the buffered events, such as the `agent.message` emitted after its model request completes. A handler with no branch for the two preview types therefore still reads a stream that is complete and correct.